**How to find a connector in Claude for Excel, PowerPoint, Word, or Outlook**

Use these steps when you are signed in to a Claude for M365 add-in with your Claude account directly and Claude needs information that your document doesn't contain. A connector is a link to an external tool, and it gives Claude context beyond the file or email you have open.

1. Open the Claude add-in in the app where you are working. The steps are identical in Excel, PowerPoint, Word, and Outlook.
2. Find the **+** button below the chat input and click it.
3. Select **Connectors** to see the available options.

**What you may find there.** For financial data, connectors commonly used with Claude for M365 include S&P Global, LSEG, and Daloopa. An analyst building a model in Claude for Excel who wants outside financial data would look at these. Any custom connectors that your organization has enabled can also be used.

**Before enabling a custom connector.** Custom connectors can introduce security risks. Read the support article "Get started with custom connectors using remote MCP" first, because it gives guidance on what to consider: https://support.claude.com/en/articles/11175166-get-started-with-custom-connectors-using-remote-mcp

**If you don't sign in directly.** On a connection through a third-party platform, for example Amazon Bedrock, Google Cloud Vertex AI, Microsoft Foundry, or an LLM gateway, the connectors are the MCP servers that your admin configures.